Lorikeet is listed as a plugin in the Claude marketplace on claude.com, at https://claude.com/marketplace/plugins/lorikeet. Its listing carries the tagline "A universal concierge for complex businesses" and offers an "Add to Claude" link, which is how the plugin can be added to Claude. The same listing describes the Lorikeet platform and names the tools that the plugin provides.